**Q: Isn't hill-climbing on an eval just a matter of persistence? If I keep rewriting our Claude app's content, the score has to keep rising eventually.**

A: That holds only while one assumption holds. The Claude API eval hill-climbing workflow (`/claude-api hillclimb`) repeats analyze, apply, run, and that loop treats every failure as caused by the artifact, meaning the content you are tuning. Early on, many failures really are missing content, so edits pay off. After the easy gaps are filled, what remains increasingly traces to four other places: the grader, the harness that runs the cases, the way the artifact is structured, or plain variance between runs. Another round of content edits can't move failures of those kinds, so each needs its own remedy once you have identified the cause.